Rori, the Rising Academies math tutor, uses Claude for off-topic questions and for soft skills. When a student asks something off-topic, Claude applies retrieval augmented generation (RAG), a method that draws on retrieved material when producing a reply, to keep the interaction appropriate and educational and to redirect it to learning objectives. Claude also powers discussions about learning mindset, normalizing mistakes and goal-setting. Anthropic's customer case study says the system incorporates strict safety guardrails specifically designed to protect young users.